A sports news site produces weekly match recaps in bulk with Claude. Past runs finished quickly, so the developer hard-coded a one-hour wait before publishing. This week the job was still running when the timer fired.

A fixed wait does not suit the Message Batches API, which processes Messages requests asynchronously. Most batches finish in under an hour, but processing can last as long as 24 hours. The actual duration varies with how big the batch is, how much demand there is at the time, and the site's own request volume. A batch can also expire without finishing inside those 24 hours.

The publishing step should poll the batch's status instead of sleeping. It should also check each request's `result` field for `expired` and resubmit those recaps.